**The `maxProseWidth` setting in Claude Code**

`maxProseWidth` is a Claude Code setting that wraps the prose in Claude's responses at a set number of columns. Without it, each line of prose stretches across the full width of the window when the terminal is wide. You set `maxProseWidth` in your Claude Code settings to cap the response width at the column count you choose.